To control when Claude Code runs in a GitLab pipeline, edit the `rules` in `.gitlab-ci.yml`. They can be fitted to manual runs, to merge request events, or to web/API triggers fired when a comment contains `@claude`. The starting point is this pair of conditions:

```yaml
  rules:
    - if: '$CI_PIPELINE_SOURCE == "web"'
    - if: '$CI_PIPELINE_SOURCE == "merge_request_event"'
```

They belong to the job called `claude` in the quick setup of the beta integration Claude Code for GitLab CI/CD. That job's stage is `ai`, its image is `node:24-alpine3.21`, and its variables include `GIT_STRATEGY: fetch`.